Almost 99% of the traffic on Zapia, BrainLogic's AI assistant for Latin America, went to smaller models, according to CTO Nicolás Loeff. He explained that his team put a lot of energy into handling as much traffic as it could in each layer in order to control costs. For fast replies at contained expense, most requests were served by the model that Anthropic's case study called the Claude family's smallest and fastest: Claude Haiku.